**Q: I only caught the name of the Code with Claude London session about building a murder mystery game business with Claude, and I assumed it was all about plotting and clues. Does it skip the production side?**

No, production is part of it. The session description for "From idea to income: how I built an AI-powered murder mystery game business with Claude" lists a "Generation pipeline for print-ready PDF kits" as one of its topics. The output named there is a kit delivered as a PDF that is ready to print. Story writing is covered too, since the description begins with getting Claude to produce coherent multi-character narratives with interlocking clues, but the PDF pipeline is listed as a topic of its own.